Lena works on a site that sells festival tickets in several tiers and also lists merchandise offered by competing sellers. She has to choose how both appear in the assistant's catalog.

Under the backend guide for Claude Commerce Agents (anthropics/commerce-agents), neither case uses variants, the records that represent one option choice within a product family. Siblings that differ in more than their option values, such as ticket tiers with their own sections and fees or plan tiers with their own allowances, stay as separate records grouped by an attribute. The entertainment example does this. For one product sold by several sellers at different prices, the constraint is that a record has one price. Lena's backend either returns the offer it would sell or lists each offer as its own record.